**Matching a skill's directory to its name over MCP**

A skill published at `skill://code-review/SKILL.md` has to call itself `code-review`, because the last segment of the directory path above the file and the declared `name` are required to agree. That name is declared in a YAML block at the very top of the file, together with a `description`. Both rules are MUST-level requirements of the Model Context Protocol (MCP) Skills extension (`io.modelcontextprotocol/skills`), and they apply to the frontmatter of every served `SKILL.md`.

```yaml
name: code-review
description: Review code using the team's checklist.
```